Tanium Cloud gives teams real-time visibility and control across their endpoints, the devices that an organization manages. It is Tanium's listing among the Claude Marketplace additions that Anthropic announced on November 4, 2026. Anthropic says that the product helps IT and security teams find and fix three kinds of problems: vulnerabilities, misconfigurations and missing patches.